**Three questions before a long tabletop session**

Dana's wedding-planning assistant holds conversations that run through venues, caterers, guest lists and seating for weeks. She condenses the history with a cron job of her own and wants to retire it. Her replies appear word by word in the app, and she cannot give that up.

Compaction in the Claude API is the feature to look at, and her three questions have answers. Can she control when it happens? Yes, the trigger is configurable. Will live replies survive? Yes, Compaction works with streaming. Can she switch it on anywhere? No, it depends on supported models and on beta headers.

Her order of work follows from that. She confirms that her model is supported, adds the beta headers that Compaction calls for, sets the trigger configuration, and tests her streaming code with Compaction enabled.